**Q: I'm a tutor, not a coder. Could I make something with Claude where my students type questions and get real answers back, or are artifacts only static pages?**

Artifacts aren't limited to static content. An artifact, something Claude builds beside your conversation that you can edit and share, can call Claude directly, which turns it into a small app. People using it can ask questions, generate content, get coaching, play games, and solve problems, and Claude adapts to what they enter.

You describe what you want, Claude writes the code, and the app runs on Anthropic's infrastructure. Each student signs in with their own Claude account and interacts with their own instance.